Token counts that add up to $20 on one Haiku model would add up to $2 on Claude Haiku 5.5 with prompts up to 100,000 tokens, or $10 with prompts over 100,000 tokens. The comparison holds for equal token counts, because every Claude Haiku 5.5 rate is a tenth or a half of the matching rate on the other model. The $20 side of the comparison is Claude Haiku 4.5, priced per million tokens at $1 base input, $5 output, $1.25 and $2 for 5-minute and 1-hour cache writes, and $0.10 for cache hits and refreshes.